An onboarding operations manager at a private bank has a simple question before her team starts using a screening agent: when a client's packet has been processed, where does the file for her reviewers appear, and which part of the agent creates it?

In the KYC Screener managed-agent template from Anthropic's `anthropics/financial-services` repository, the file comes from `escalator`. It produces a spreadsheet at this path, where `<packet>` is a placeholder for the packet:

```
./out/escalation-<packet>.xlsx
```

`escalator` is the template's Write-holder, the tier that is given the ability to write. Its tools are `Read`, `Write` and `Edit`, and it has no connectors. It does not touch the onboarding documents, which the template treats as untrusted; only `doc-reader` does that. Any risk rating from the agent is a recommendation, and the compliance officer makes the decision.